Weeks passed between the day a crop-planning software company matched a farm cooperative against Anthropic's file of qualifying companies and the day it recorded the result through the Claude API. The update came back with a `400`.

One cause is a retired version. Anthropic can retire versions of the zero data retention (ZDR) eligibility list, and a mark that names a retired version's ID is rejected with that status. The company matches the cooperative again, against the newest version, and sends that version's ID. In Python, with both sample IDs replaced:

```python
client = anthropic.Anthropic()

profile = client.beta.user_profiles.update(
    "uprof_011CZkZCu8hGbp5mYRQgUmz9",
    policy_attestations={
        "efs_edc_20261119": {
            "type": "list",
            "eligibility_list_id": "elst_011CZkZEw1jJdr7oATSiWoB2",
        },
    },
    betas=["platform-efs-attestation-2026-11-05"],
)
```

A `400` can also mean a missing beta header, an unpublished ID, no access to the list, or a `policy` value where a list version is required.